Two common tasks with Claude Code plugins are finding one to install and checking or removing one that is already installed. To browse and search what the added marketplaces (shared plugin sources) offer, a user opens the Discover tab. To see every component that an installed plugin brought in, manage that plugin or remove it, the place to go is the plugin panel.